**Worked example: handing a refused turn to another model (beta Claude Messages API)**

Suppose an application calls `POST /v1/messages` with `resumption` enabled and gets back `stop_reason: "refusal"`. That value says streaming classifiers stepped in over a possible policy violation. The response's `stop_details` contains these fields, among others:

```json
{
  "type": "refusal",
  "resumption": {
    "type": "available_on_other_model",
    "token": "..."
  }
}
```

The type `available_on_other_model` signals that the opaque `token` lets a different model take over the turn. Had the type been `unavailable`, no token would exist, and `resumption` would be `null` if the request had not enabled it.

The application has 5 minutes from the refusal before the token expires. It sends the request again with three changes:

- `model` names a permitted fallback target of the model that refused.
- `fallbacks` is left out.
- `resumption` is `{"type": "enabled", "token": "..."}`, with the token from the refusal.

One decision remains, and it is expressed through `messages`. If the application wants the fallback model to continue the turn, `messages` must end in all of the turn's complete blocks. If it wants the turn started again, it sends none of those blocks.

In Python, working on the parsed JSON bodies, the start-again form looks like this:

```python
def restart_on_fallback(request, response, fallback_model):
    body = {k: v for k, v in request.items() if k != "fallbacks"}
    body["model"] = fallback_model
    body["resumption"] = {
        "type": "enabled",
        "token": response["stop_details"]["resumption"]["token"],
    }
    return body
```

Here `messages` stays as it was in the original request, assuming it held none of the refused turn's blocks.